A platform team lead, Marcus, has five engineers each writing instructions for automated helpers, and no two drafts share a layout. He wants one skeleton that everyone can start from.

The `system-prompt-design.md` reference in Anthropic's plugin-dev toolkit for Claude Code plugins supplies it. According to that guide, every agent system prompt should follow the same core structure, which it calls "proven": an opening line naming the role and domain, then five headed parts in this order.

```markdown
You are [specific role] specializing in [specific domain].

**Your Core Responsibilities:**

**[Task Name] Process:**

**Quality Standards:**

**Output Format:**

**Edge Cases:**
```

Marcus's engineers fill in the bracketed placeholders for their own agents and write content under each heading. `[Task Name]` becomes the name of the work, as in the guide's own "Analysis Process" or "Validation Process".